The `trigger` parameter of the `compact_20260112` edit decides when threshold compaction, the beta Claude Messages API feature that summarizes older context automatically, begins. It is an object with a `type` and a `value`, and its default is `{"type": "input_tokens", "value": 150000}`. The only supported trigger type is `input_tokens`. The `value` must be at least 50,000 tokens. Requests use the beta header `compact-2026-01-12`.